# Worked example: offering 1M context in Claude Desktop on 3P

An administrator has confirmed that their deployment accepts 1M-token context for `claude-sonnet-5`, and has made no such check for `claude-opus-4-8`. They build the value of `inferenceModels`, the key (since version 1.2581.0) that lists the models in the picker, replaces discovered ones and makes its first entry the default.

**Step 1: add the 1M variant.** The `supports1m` attribute adds a 1M-context variant of a model to the picker. It belongs only on entries whose deployment accepts 1M-token context, so the Opus entry stays a plain ID string.

```json
[
  {"name": "claude-sonnet-5", "supports1m": true},
  "claude-opus-4-8"
]
```

**Step 2: reduce Sonnet 5 to one option.** Adding `prefer1m` shows a single option for that model and requests 1M from the provider. The administrator also sets `labelOverride`, the name displayed in the picker, which would otherwise be auto-formatted from the ID.

```json
[
  {"name": "claude-sonnet-5",
   "supports1m": true,
   "prefer1m": true,
   "labelOverride": "Sonnet 5 (1M)"},
  "claude-opus-4-8"
]
```

Putting `prefer1m` on the Opus entry would do nothing, since that entry does not offer 1M.

**Alternative: one setting for all models.** The boolean key `modelPrefer1mContext`, available since version 1.28929.0, makes every model that offers 1M context show only its 1M option. A listed model counts as offering 1M when its entry sets `supports1m`, so here only `claude-sonnet-5` is affected. A deployment with no list relies on the gateway instead: a model offers 1M when the gateway's model list marks it.